**The /fireworks command in Theme Examples**

`/fireworks` is a command in Theme Examples, a Claude marketplace plugin whose themes are animated backdrops behind the chat in the Claude desktop app. The command sets off fireworks by hand:

```
/fireworks
```

The same effect also has a trigger that needs no command: when Claude says "merged", the plugin sends fireworks off over the theme.